**Evenly paced starts in an MCP Inspector load test**

When an MCP Inspector load test is paced, a stall on the server does not trigger a rush of catch-up calls afterwards. Call starts are spaced at even intervals of `1/rate`, and a start that finds all workers occupied is discarded. Pacing is less precise at very high targets: from the high hundreds of calls per second upward, the Inspector only approximates the rate. This pacing comes from `--load-rate <n>`, and only runs that set it get three extra summary fields, `plannedStarts`, `droppedSlots` and `achievedRate`.

```bash
mcp-inspector --cli <server> --method tools/call --tool-name search \
  --tool-arg query=mcp --load --load-rate 40 --load-duration 6
```